A publishing company wants its mockups to carry the house style automatically. One employee, Noor, works on a children's imprint with a different look, and another, Felix, sometimes sketches concepts that shouldn't follow the brand at all. Both worry that a company-wide setting would lock them in.

Claude Design leaves room for all three needs. A design system keeps colors, type and components in one place in Claude, and once an organization has set a default one, Claude uses it for any design the team starts.

That default can be overridden per person. Noor can set her own default instead, choosing the design system that suits her imprint. Felix can turn the organization's default off for himself. Colleagues who change nothing continue to get the organization's design system in the designs they start.